**The names are nearly identical, so I'm a bit lost. How did Anthropic explain the difference between Code with Claude and Code with Claude: Extended?**

On its page for the London Extended event of 20 May 2026, Anthropic drew the line in two sentences: "Code with Claude is where you hear what's new. Extended is where you see it in the wild." The Extended programme consisted of founder stories, builder deep-dives and laptops-open workshops from Anthropic's Applied AI team. Its audience differed as well, since Extended was a second event just for independent developers and early-stage founders.